The session sandbox in Claude Managed Agents (beta) handles three kinds of work for the agent: code execution, file operations, and bash. It takes the place of infrastructure that the developer supplies in a Messages API agent loop, where running agent-generated code means provisioning a sandbox of your own.